**Checklist before launching an agent with open networking?**

*We can't predict which sites our Claude Managed Agents (beta) agent will visit, so `unrestricted` it is. What should I go through first?*

Start with what the agent holds. In `unrestricted` mode, sandbox code can contact any host outside a general safety blocklist and anything in the sandbox can leave, so keep secrets and sensitive files out of it. Give the agent only the credentials that this task needs.

Then think about oversight. A permission policy determines whether a tool call runs without approval, and the agent toolset defaults to `always_allow`. Consider switching the `bash` tool to `always_ask` or `auto`. Watching the session's events is also worth considering, so that you can follow what the agent is doing.